# Briefing: Doppel's self-healing phishing defense

**The company.** Doppel is a small North American software company with a unified platform for stopping phishing and other social engineering attacks. Those attacks target people and, increasingly, the AI agents that act for them. Anthropic's customer case study on Doppel, which lists the Claude Agent SDK as the product in use, says that more than 300 customers rely on the platform, dozens of the Fortune 500 among them. They are enterprise security teams led by CISOs (chief information security officers) in financial services, healthcare, defense, tech, retail and other sectors.

**The problem.** By the case study's account, attackers using AI can produce phishing pages, lookalike domains and voice clones in minutes, then run them over email, SMS, phone and social media at once. Rahul Madduluri, Doppel's Co-founder and CTO, said that a defense relying on someone to investigate each miss and patch detection weeks later can't keep up. "Our systems need to evolve at the rate attackers do," he said.

**The response.** Doppel built a self-healing system, one that learns from real-world email threats. Claude diagnoses detection failures, helps find the pattern behind an attack and suggests changes so that Doppel can detect similar threats later.

**Results reported in the case study:**

- A detection fix is created and tested within hours of a miss, where it used to take days, weeks or months.
- Accuracy on the sealed holdout set, a group of examples that models are never tuned against, rose from about 90% to 97% as of December 2026.
- About 68% fewer legitimate emails were flagged as malicious, with no dip in malicious recall, the share of malicious email that gets caught.